**Hooks compared with output styles in Claude Code**

A hook is run by Claude Code itself at a lifecycle event, so it doesn't rely on Claude following an instruction. That makes it the right feature for anything required every time without exception, such as formatting after each edit or blocking a command. An output style, by contrast, only gives Claude instructions about role, tone, and response format, and it can't guarantee that something always or never happens.